# Questions and Answers: Skills and Commands in Claude Code 2.1.314

**What does the bundled dataviz skill do with a request for a pie chart?**
Since Claude Code version 2.1.314, it answers pie and donut chart requests with ranked bars, or with a segmented bar that prints its values.

**Does the dataviz skill say anything about axis labels?**
Yes. It advises printing y-axis tick labels in full when they are under 10,000. For horizontal tick labels, it advises printing them in full under a million, where they fit.

**What changed in the `/claude-api` skill?**
Its Datadog setup for API tracing now sends the header `dd-llmobs-enabled: true`, which is what the Console does. Its instructions for installing `ant` no longer include the macOS `xattr` step, which was outdated.

**Will a session that begins with a skill get a name?**
It will. A session that opens with a skill, or with a prompt-based command such as `/security-review`, now takes its automatic title from that skill or command. Such sessions used to stay untitled.

**Can prompt history find something that was pasted?**
Ctrl+R now matches text inside collapsed `[Pasted text]` pills, the compact markers that stand in for pasted content.

**When does `/ultrareview` check workspace trust?**
It checks before running git, the same order that `claude ultrareview` follows.

**Will Claude edit an organization's server-managed settings without asking?**
Claude's file tools now ask before editing the local copy of those settings, just as they ask before editing the user's settings files.